**Choosing Google Cloud as Claude Desktop's provider**

Trying Claude Desktop on one device against Claude Models on Google Cloud (Google managed) starts with telling the app which provider to use. The value to choose is Vertex AI, as Agent Platform was formerly called, and the field that takes it is Inference provider in the Connection section. You find that section in the in-app configuration window, reached through Developer → Configure Third-Party Inference….